Anthropic's 2025 Economic Index found that complex tasks required disproportionately more context to execute well. It identified a relationship that stayed stable across tasks: every 1% increase in input context length was associated with a 0.38% increase in output quality and length. The 2026 State of AI Agents Report cites this result under the heading "Context is the real bottleneck."